After fixing a broken webhook server, an engineer may expect the missed Claude Managed Agents notifications to flow in once the endpoint is live again. They will not arrive: anything emitted while the endpoint was switched off is never resent. The switch-off itself is recoverable in the Console, whether it came from a redirect, a non-public address or prolonged delivery failure. The mechanism is called auto-disable, and the endpoint's `disabled_reason` shows which trigger fired.